In January 2025, the developer of a bike shop's repair chat was juggling two annoyances. She tracked by hand which part of each growing conversation had been cached earlier, and she could not fix the opening words of a reply when her parts lookup tool was in use.

The Claude API release of January 15, 2025 addressed both. Prompt caching, which reuses prompt content across requests, became easier: after a cache breakpoint (the marker for what to cache) was set, the API automatically read from the longest previously cached prefix. Her bookkeeping about earlier prefixes was no longer needed for that.

The same release allowed Claude's response to be prefilled when using tools. Prefilling means supplying the beginning of the response, so she could start replies with the shop's heading while keeping the parts lookup tool in the request.